The database migration at a film-festival submissions site is finished, and the Claude agent built to help with it has no further work. So far the developer has marked it as retired only by adding a comment to a config file, with a date typed by hand.

Claude Managed Agents lets the code archive the agent itself. In the PHP SDK's beta namespace, the call needs the agent ID and returns the archived agent:

```php
$archived = $client->beta->agents->archive($agent->id);
echo "Archived at: {$archived->archivedAt->format(DateTimeInterface::ATOM)}\n";
```

The ID is the value stored when `$client->beta->agents->create()` made the agent. On the returned object, `archivedAt` holds the time of archiving, and `format(DateTimeInterface::ATOM)` renders it as text, so the project's closing note can use that timestamp in place of the hand-typed date.